**Usage and Cost Analytics API on Claude Platform on AWS**

Claude Platform on AWS offers both endpoints of the Usage and Cost Analytics API (beta): `GET /v1/organizations/analytics/usage` for token and request counts, and `GET /v1/organizations/analytics/cost` for cost in USD. Requests go to the Claude Platform on AWS base URL and use that platform's authentication rather than an Admin API key. AWS IAM authorizes them through the `ListAccountUsage` and `ListAccountCost` actions. One request covers only the workspaces in the AWS region of the endpoint called, so an organization-wide report requires a call to each region's endpoint.